**Locating the crash site in a Sentry stack trace**

The place where the code crashed is the last frame of the stack trace, not the first, because Sentry orders frames outermost → innermost. To reach it, find the item in the event's `entries[]` list whose `type` is `exception`, open one of its `data.values` (each has `type`, `value`, `module` and `stacktrace`), and take `stacktrace.frames[-1]`. That frame reports `filename`, `function`, `lineNo`, `colNo`, `context`, `vars` and `inApp`. This layout is described by the sentry-api skill in Anthropic's claude-tag-plugins repository.

```json
"stacktrace": {"frames": [{"filename","function","lineNo","colNo","context","vars","inApp"}, ...]}
```